AdvisorWorld Reference Data is a Claude marketplace plugin for U.S. state income, estate, and inheritance tax reference data. According to its marketplace listing, it keeps five kinds of values distinct: missing, uncited, unverified, pending-final, and not-applicable. The listing states that these values "remain distinct and are never silently treated as zero." A missing value, for example, stays separate from a not-applicable one, and neither is quietly read as 0.